**Q: My plan was to tick off yes or no for each feature from competitors' websites and count the totals. Is that how the competitive-brief skill approaches it?**

No, it advises against each part of that plan. The competitive-brief skill in Anthropic's product-management plugin says to rate features from real product experience, customer feedback and reviews, not just marketing claims. It treats features as existing on a spectrum, so "Has feature X" is less useful than "How well does it do X?"

Totals mislead as well: the skill says to weight the comparison by what matters to your target customers, not by total feature count. It also asks for a "why it matters" for each capability area, meaning each category of features, since not all features matter equally to buyers.